Replacing the default prompt of the Claude Code GitHub Action altogether, without losing access to key contextual data, was a goal on Anthropic's path to `v1.0`. The plan relied on template variables such as `$PR_COMMENTS` and `$PR_FILES`, which would give users full control over the initial context that Claude receives. The action's beta-era roadmap called this feature "Customizable base prompts".